Which software should be installed when preparing a container for Claude Fable 5.1 vision tasks? The model, running as an agent, does its best work on dense charts and other complex visuals when it can repeatedly analyze, crop, and visually verify. The container therefore needs the raw images or videos and basic libraries for processing images. Two examples of such libraries are PIL and OpenCV.